Earlier thinking can disappear from the prompt even on Claude Opus 4.5 and later, which keep all prior thinking by default. One cause is a context edit that names thinking block clearing but sets no retention value: the Claude API then uses `{type: "thinking_turns", value: 1}`, whatever the model. The per-model default applies only to requests that leave the strategy out. The strategy in question is `clear_thinking_20251015`, its option is `keep`, and both belong to the context editing beta (header `context-management-2025-06-27`).